**Hardening settings in the MCP Tunnels `docker-compose.yaml`**

`setup`, `cloudflared` and `mcp-gateway`, the three services in the reference Compose file for MCP Tunnels (private beta), all pin their images by SHA256 digest and share this block:

```yaml
user: "65532:65532"
read_only: true
security_opt:
  - no-new-privileges:true
cap_drop:
  - ALL
```

The two long-running services, `cloudflared` and `mcp-gateway`, add `restart: unless-stopped`; the one-time `setup` service does not. You remain responsible for adapting the reference deployment to your organization's security requirements.